Creating a workspace or an external key affects the entire organization, and on Claude Models on Google Cloud (Anthropic managed) that scope determines which IAM role Terraform needs. If a configuration for the Anthropic provider includes `anthropic_workspace`, `anthropic_external_key` or another resource with organization-wide effect, make sure the account behind your Application Default Credentials has been granted `roles/claude.admin`.